**Q: My friend on Max has a newer-looking Claude side panel in Chrome. I'm on my company's Enterprise plan and still have the old one. Did I miss an update?**

This is most likely an organization setting. On Pro, Max, Ultra, and Team plans, the Claude in Chrome side panel runs as a Claude Cowork session, which is what your friend is seeing. Enterprise plans have an extra requirement: an owner or admin has to enable two things for the organization, Claude in Chrome and Cowork in the cloud. Both must be on. Until then, the Enterprise side panel keeps the classic experience. Ask your admin to enable them if you want the Cowork side panel.